`~~CRM` marks the CRM category in the files of the Customer Support plugin, found in the `anthropics/knowledge-work-plugins` repository. The placeholder means whatever CRM tool the user has connected. HubSpot is the included server for this category, while Salesforce and Pipedrive are listed as other options. Because the plugin's workflows are described by category rather than by product, any MCP server in the CRM category works in that role.